In a smart thermostat startup's test agent, one shell call activates a virtual environment and the next fails because the test runner cannot be found. A request to restart the shell reports success and changes nothing.

The team copied the bash handler from Anthropic's orchestration mode example for the Claude API (Python). The contract of the `bash_20250124` tool describes one persistent shell session, but for clarity the example opens a fresh subshell for every call, so the activation vanishes when the call ends. Its restart branch only returns a message:

```python
def handle_bash_block(block) -> tuple[str, bool]:
    if block.input.get("restart") is True:
        return "Shell restarted.", False
```

A production agent should put a long-lived shell behind the tool. The working directory and environment then carry over between calls, and the `restart` action has a real session to act on, as the contract describes.